**Q: How do I calculate the biggest undistorted screenshot size that Claude's API won't shrink? Code welcome.**

Anthropic's May 2026 computer use guide provides a Python function, `compute_max_api_fit`. It derives height and width from the pixel budget and the native aspect ratio, caps the longer edge at `MAX_LONG_EDGE`, never upscales beyond native size, and returns integers. The constants shown, 1568 and `1_150_000`, are for the Claude 4.6 family (Opus 4.6, Sonnet 4.6, Haiku 4.5). Opus 4.7 uses 2576 and 3.75 MP.

```python
import math

# 1568 for 4.6 family, 2576 for Opus 4.7
MAX_LONG_EDGE = 1568

# 1.15MP for 4.6 family, 3.75MP for Opus 4.7
MAX_PIXELS = 1_150_000

def compute_max_api_fit(native_w, native_h):
    """Compute the largest resolution that fits API limits
    while preserving aspect ratio."""
    aspect = native_w / native_h

    # Compute max dimensions from pixel budget
    h_from_pixels = math.sqrt(MAX_PIXELS / aspect)
    w_from_pixels = h_from_pixels * aspect

    # Apply long edge constraint
    if native_w >= native_h:
        w = min(w_from_pixels, MAX_LONG_EDGE)
        h = w / aspect
    else:
        h = min(h_from_pixels, MAX_LONG_EDGE)
        w = h * aspect

    # Never upscale beyond native
    w = min(w, native_w)
    h = min(h, native_h)

    return int(w), int(h)
```